**Is dropping `temperature` alone enough when migrating to Claude Haiku 5.5?**

*A reviewer told me to delete `temperature`. I planned to lean on `top_p` or `top_k` for the same control.*

Remove all three. Moving Messages API code to Claude Haiku 5.5 includes taking the sampling parameters `temperature`, `top_p` and `top_k` out of your requests, so swapping one for another isn't the route. Search your request-building code for each name and omit them whenever the model is `claude-haiku-5-5`.

Prompting takes over the job of guiding the model's behavior. Work out what each setting was meant to achieve in your application, such as a consistent style or more varied phrasing, and state that goal in the prompt as an instruction.